Typing the word "workflow" stopped triggering a dynamic-workflow run in Claude Code 2.1.160. Requests for a workflow phrased in the user's own words continued to work after the change. The release replaced the old `workflow` trigger with a new keyword, which appears in violet when it is entered in the prompt input. That keyword is:

```
ultracode
```